**Unreadable numbers that still rank passages**

During a code review at a gardening-supplies firm, a senior engineer objects to a colleague's design. The design stores a long list of numbers for each help article chunk, and nobody can say what any single number means. He doubts that such data can help choose passages for Claude.

The lists are text embeddings, numerical representations of meaning made by an embedding model. They are useful despite their opacity because they capture semantic meaning in a way that allows mathematical comparison between different pieces of text. No individual number needs a label for that. In a RAG (retrieval-augmented generation) system, the customer's question is embedded as well, and its embedding is compared mathematically with the chunk embeddings to determine similarity. The most relevant chunks then go into Claude's prompt. On Vertex AI, the Claude Academy course creates the embeddings with `text-embedding-005`.